**Tool search and mid-conversation tool changes: two cache-preserving features**

Tool search and mid-conversation tool changes both alter which tools Claude can see in the Claude API without discarding the prompt cache. The tool search tool, a server-side tool, appends the schemas that Claude discovers to the request instead of swapping them in. Mid-conversation tool changes, a beta that needs the header `inline-tools-2026-09-15` or `mid-conversation-tool-changes-2026-07-01` and is not available on Claude Sonnet 5, add or remove tools between turns while the cached prefix survives. The first serves discovery by Claude, and the second serves control by the application.